Test reports for a chess-commentary bot show a blank whenever a response field holds nothing usable, and the developer can't tell what the blank means. The field might never have been sent, might be an explicit null, or might hold something other than a string.

The Anthropic Java SDK separates these cases with `com.anthropic.core.JsonField`, the raw-value wrapper returned by a property's underscore-prefixed method. `isMissing()` means that the property is absent from the JSON response. `isNull()` means that it was set to literal null.

```java
import com.anthropic.core.JsonField;
import java.util.Optional;

JsonField<String> id = client.messages().create(params)._id();

if (id.isMissing()) {
    // absent from the JSON
} else if (id.isNull()) {
    // literal null
} else {
    Optional<String> jsonString = id.asString();
}
```

`params` is a `MessageCreateParams`. In the last branch, `asString()` returns an `Optional<String>` showing whether the value was provided as a string. Other methods include `asNumber()` and `asBoolean()`.